**Q: I denied a file with `denyRead` on Linux, then added a symlink to it in `allowRead`. Since `allowRead` wins in srt, that cancels the deny, doesn't it?**

It doesn't. On Linux, Anthropic Sandbox Runtime (srt) matches read-side entries by the name they are, not by what they point at. Your `allowRead` entry names the link, so the deny on its target stays in force. A `denyRead` entry naming a file is lifted only by an `allowRead` entry naming that same file. The same matching rule blocks a trick from the other side: an `allowRead` entry re-allows only the name it names, so a link planted at an allowed path cannot re-open a denied one. To make the file readable, list the file's own path in `allowRead`.